Linux machines and Windows Subsystem for Linux (WSL) distributions share one path for Claude Code's administrator policy file. An administrator of Claude Desktop on third-party (3P) looks there for existing settings before deploying a new key, and does not rely on Claude Desktop's policy locations, which are different. The policy is known as Claude Code managed settings, and on both Linux and WSL the file is:

```
/etc/claude-code/managed-settings.json
```